`inferenceGatewayAutoModeServerChecks` set to off, in Claude Desktop on third-party (3P) with an LLM gateway, leaves Manual shell commands in the Claude tab with no check. Other risky actions are reviewed by a built-in check, but only until Anthropic ends that check. From then on, apps ignore the off value for those other actions. The key, called **Server-side Auto mode checks** and available since version 4.16336.0, is deprecated in favor of **Allow Auto mode**.